Your Claude Code mod can add its own messages to the debug log, next to the lines Claude Code writes about loaded modules and failed hooks. Write `$.ui.log('message', { to: 'debug' })` to do so. Take care to include `{ to: 'debug' }`: if you leave it off, the text appears as a dim line in the transcript rather than in the log. Both destinations use the same function, `$.ui.log`.